**Worked example: combining an orders agent with its partner**

Step 2 of Anthropic's single-agent-loop-kit merges two subagents that sit behind a router into one agent. Suppose one subagent looks up orders, and a second one's prompt says "you need a tracking id, ask the router to call orders first". The step would have Claude proceed as follows.

**Prompt.** Claude reads both prompts and both tool lists side by side, then writes one prompt. The procedure and domain knowledge from each agent carry over. The quoted line is deleted, along with any other instruction the two had about each other, since one agent now does both jobs. If the prompts contradict each other somewhere, Claude does not silently pick a side. It lists the conflict in `PLAN.md` for the owners.

**Tools.** Duplicate wrappers around the same API are removed. If the order lookup's output is always the input to the other agent's lookup, Claude writes one tool that does both lookups and returns both results. The tools end up grouped by what the user wants, not by API.

**Router.** A single entry replaces the two, and the rule about calling orders first is deleted. The old pair's code and prompts stay in the repo where the router cannot see them until the person says keep, so the variant being scored offers the merged agent alone.

**Moved rules.** Suppose either prompt contained a hard limit and that limit went into a tool during the merge. The kit requires proof that it holds: Claude calls the tool directly with a case that must be refused and keeps that call as a unit test.